**Q: Our app on the Claude API is growing and we're using roughly 30% of our rate limits. Can I ask for an increase now, to be safe?**

Not yet. Requests for higher Claude API rate limits are made in the Claude Console, and you can make one only when you're using at least 50% of your current limits. At around 30%, you're below that threshold.

When your usage gets to half of your limits or more, go to the Claude Console and request the increase there. The Console also displays your usage tier and current limits, so you can check what you have today. A deposit or purchase isn't a shortcut, since tiers are assigned automatically. If you need custom limits or committed capacity, Anthropic's sales team is the contact.